Tools, prompts, and resources are the three kinds of content that the Model Context Protocol (MCP) places on the server side of its architecture. They are held not in the developer's application, which plays the MCP Client role and talks with Claude, but in the component that the application connects to. That component is called an MCP Server, and it serves as the interface to an outside service such as GitHub.